Who launches a non-interactive ultrareview decides whether Claude Code will review an entire repository when a branch has no merge base. When Claude issues the command on your behalf, such as via the Bash tool, that whole-repository review is refused. When you issue it yourself, the act is taken as agreement to the fallback and to the billing and terms prompt, and no confirmation interrupts the run. The command in question, part of the research preview ultrareview feature, is `claude ultrareview`.